Three candidate designs per calendar row is the default the business owner sees, unless a different number was chosen at pre-flight, before the campaign began. Work moves through the calendar a single row at a time: candidates are generated, verified, exported and visually checked, failures are retried, the results are presented, and the next row waits until the owner has picked one. Rows whose `Path` value is anything other than `Canva (social)` are removed beforehand. This sequence makes up Stage 3, Canva design generation, in the canva-creator skill of Anthropic's small-business plugin.